Anthropic's description of the webinar "Claude Cowork in an Hour: Where do I start?" gives an explanation for why people stall after hearing about Claude Cowork or even opening it. By Anthropic's account, difficulty of use is not the cause. The obstacle is that "it can do anything" is surprisingly hard to act on when a person has many things due (the description says "forty things") and no idea which one to hand over first. The webinar is presented as the session for that moment.